Evidence that a cached prompt is being hit comes from the Claude API response, not from the request. A Go developer who has marked a long system prompt for prompt caching can send the request and inspect the usage figures it returns:

```go
resp, err := client.Messages.New(context.Background(), params)
if err != nil {
    log.Fatal(err)
}
fmt.Println(resp.Usage.CacheCreationInputTokens, resp.Usage.CacheReadInputTokens)
```

The two usage fields that the Claude Go SDK exposes for this purpose are `CacheCreationInputTokens` and `CacheReadInputTokens`.